**Reporting a scripted verdict without altering it**

If Claude disagrees with a rule behind a modernization verdict, it may state the disagreement, but the verification file stays unchanged, no reason is softened and no verdict is altered. The user sees each module's verdict with its reasons quoted exactly, along with the limits of what has been proved and an unsigned sign-off block. Folders classed as test tooling, which are not judged, are named too, and a rewrite also gets its P0 rule table. The Code Modernization plugin's `modernize-verify` command requires this once the proof pack script has run.